**Stopping idle compaction on Claude Code before v2.1.290**

On a Claude Code version older than v2.1.290, the way to keep a long, unattended conversation from being compacted is to turn off `autoCompactEnabled`, the auto-compaction setting that idle compaction depends on. The dedicated key for this purpose has no effect on those versions, because Claude Code reads it only from v2.1.290 onward. That key is `idleCompaction`.